**Q: We're on Enterprise, and my Claude side panel in Chrome behaves differently from a friend's on Max. Hers acts like Cowork and mine doesn't. Is my install broken?**

Probably not. The Claude in Chrome side panel runs as a Claude Cowork session, but on Enterprise plans that depends on a step that an owner has to take. The owner must enable two things: Claude in Chrome, and Cowork in the cloud. Until that happens, your side panel uses the classic experience.

One way to tell the two apart is "Manually approve" mode. The classic side panel shows a plan for you to approve before Claude starts, while the Cowork side panel shows no plan and asks before each action. If you want the Cowork version, ask an owner of your Enterprise plan to enable both.